**Q: We route Claude Code through an LLM gateway with `ANTHROPIC_BASE_URL`, and every model fails with "There's an issue with the selected model." Tool search is off behind gateways, so that can't be it, right?**

That assumption is out of date. Before v2.1.304, tool search was off behind a gateway unless you turned it on with `ENABLE_TOOL_SEARCH`. By default, Claude Code now sends tool search fields: `defer_loading` fields on tools and `tool_reference` blocks, along with the `anthropic-beta` header that enables them.

When `ANTHROPIC_BASE_URL` points at a gateway and every model fails with this error, check that the gateway accepts those tool search fields. Check the upstream that the gateway forwards to as well, since both need to accept them.